Balancing quality of results against cost is the test that Staff Engineer Nicolas Klarman applied to Doctolib's Claude Code setup. In Anthropic's case study of the healthcare company, he said the Opus plan mode "currently brings the best setup possible between quality of results and cost optimization." His judgment is tied to that moment, since Doctolib reviews its default configuration again when new models come out.